**Q: I just installed Claude for Manufacturing. Do I have to type the exact name "root-cause-capa" to get a root cause investigation going?**

No. The plugin's README says you describe what you need and the right skill picks it up. The root-cause-capa skill lists the phrases it is meant to respond to: "why did this happen," "root cause," "write the 8D," "investigate this nonconformance," "CAPA," or "the customer wants a corrective action report." The 8D is the eight-section corrective action report that the skill drafts, and CAPA means corrective and preventive action. So a quality engineer who asks "why did this happen" about a rejected part, or who says the customer wants a corrective action report, is using wording that the skill is written for.